Enterprise-managed auth is a beta feature from Anthropic for organizations on a Claude Team or Enterprise account. It lets the organization provision MCP connectors for the entire account through its identity provider, usually abbreviated IdP. Access to the beta runs through a waitlist, and an organization joins by filling out the form at claude.com/form/ema-waitlist.